An organization that has built a useful custom Claude skill, say one holding its brand colors and fonts, may want every one of its users to have it. On Team and Enterprise plans, this is done by provisioning the skill for the organization. Skills, which package instructions and optional resources for Claude around a skill.md file, work only when code execution is turned on.